**We have two Anthropic organizations. If I hook our Cloud Storage bucket up to the wrong one, can I delete it and redo it in the other?**

Not once a workspace has used it. For customer-owned storage in Enterprise Frontier Safeguards (beta), the point of no return is saving or creating a workspace with the bucket selected in the Claude Console, or the first successful attach request in the Admin API. From that moment you can't delete the storage destination, which the API calls External Storage (Anthropic's record of your bucket). No other Anthropic organization can use that bucket for customer-owned storage either.

So check beforehand. In the Console, confirm you're in the organization whose workspaces will use the bucket. With the API, confirm your key or token belongs to that organization.